Multi-format content is a Pulpit AI feature, powered by Claude, that takes a single sermon and transforms it into several kinds of material. Anthropic's case study on Pulpit AI lists four formats: devotionals, social media posts, e-books and discipleship materials. The feature fits the product's overall purpose, which is to let pastors upload one sermon and receive 20+ pieces of content from it.